Certificate authority trust is the third of four steps for allowing a Git host in self-hosted Claude Managed Agents, and it applies only when the host uses a private certificate authority. In that case you trust the authority in addition to listing the host under `git.allowed_hostnames` in the settings file. The step comes after the handling of private addresses and before the last step, which is applying the change.